**Glossary: events and fields for inspecting a dynamic workflow run**

The entries below apply to Claude Managed Agents (beta, header `managed-agents-2026-04-01`, which the SDK sets automatically).

**Workflow.** What an agent with dynamic workflows writes in order to start a workflow run. The Claude API returns it on no stream and from no endpoint. A client sees only the labels of the run and its phases, together with what the workflow passed to each thread.

**Thread.** A context-isolated event stream inside a session, with its own conversation history. The threads of a run share the session's container and files.

**`workflow_run.created`.** The event that carries the name and description of a run and of every phase in it. Names are cut to 64 characters here, so a long phase name shows only in part.

**`agent.thread_message_received`.** A thread's first input from the workflow is recorded as an event of this type. Look for it on that thread's own stream.

**`system` on the thread's `agent`.** The prompt that the workflow wrote for the thread's agent. The field shows what the workflow supplied only when the workflow defined that agent. For any other agent, the first input is the place to see what the workflow handed over.

**`agent.thread_context_compacted`.** On the primary thread, this event is a warning for anyone who wants the workflow text. The way to read a workflow is to ask the agent, in a paid turn, to write it out again from its own context. After a compaction the workflow may be gone from that context, and the request may not succeed.